Priya has just joined a manufacturer as its only regulatory counsel. She wants an assistant to know what she watches, which internal policies exist, and what counts as important enough to act on before she asks it for anything else.

The regulatory-legal plugin in Anthropic's Claude for Legal repository (anthropics/claude-for-legal) begins with a setup conversation for this purpose:

```
/regulatory-legal:cold-start-interview
```

It covers three things: the watchlist, the policy index and materiality. Starting here matters because each practice-area plugin in the repository is built around a cold-start interview that learns the lawyer's playbook and a `CLAUDE.md` practice profile that every skill reads from.

When Priya later needs to organize her matters, the same plugin offers `/regulatory-legal:matter-workspace`, which manages matter workspaces at the practice level.